**Why the count did not drop**

Sofia maintains a research assistant and wants to preview how small a conversation will become once it is summarized. She measures the request with and without the summarizing option, gets the same number twice, and suspects a bug.

This is the defined behavior of the Claude API's beta `POST /v1/messages/count_tokens` endpoint. It accepts the `compaction` parameter and ignores it, so the count it returns is for the conversation in `messages` as sent.

The parameter acts on `POST /v1/messages`. There it makes the call a compaction request: the conversation is summarized and the response holds only a `compaction` block, which later requests send first in `messages` in place of the summarized messages. The counting endpoint produces no such summary, so Sofia should read her number as the size of the full, unsummarized conversation she submitted.